"Deploying Claude across the legal industry," published by Anthropic on May 15, 2026, listed six kinds of work in which legal teams were running Claude: contract review and redlining, M&A (mergers and acquisitions) diligence, privacy impact assessments, regulatory monitoring, litigation prep, and outside counsel oversight. Anthropic added that most of these teams were running more than one Claude product to do that work.